Every autumn, Helen plans a trade show using a Claude project full of vendor conversations and draft schedules. Between shows the project sits untouched for most of a year. Her company has just limited project storage to three months, and she wonders what will be left next autumn.

On a Claude Enterprise plan with custom data retention, a project that reaches the end of its retention period is deleted as a whole, including every chat and artifact within it. Three months counts as 90 days, measured from the project's last update, such as a newly created chat or a change to the project knowledge base. Left idle that long, Helen's project, vendor chats and schedule artifacts will all be permanently gone and cannot be recovered.